**Q: What counts as a plain "deficiency" in the sox-testing skill, and what should I weigh when I find one?**

The sox-testing skill in Anthropic's finance plugin, published in the knowledge-work-plugins repository, defines a Deficiency this way: "A control does not allow management or employees to prevent or detect misstatements on a timely basis." It lists three things to consider when assessing one. The first is the likelihood of misstatement, the second is the magnitude of potential misstatement, and the third is whether compensating controls exist. Deficiency is one of three classifications in the skill's control assessment step, alongside Significant Deficiency and Material Weakness.